A Pydantic model passed as `output_format` to `parse()` or `stream()` in the Python SDK keeps working on Claude Opus 5.6. It needs no code change and no beta header, because the SDK sends it as `output_config`. A schema dictionary is treated differently: in Python SDK v1.0 and later, passing one as the deprecated `output_format` raises a `TypeError`, and its value belongs in `output_config.format`.